**Which scope name goes into the operator's scope test when Keycloak is the authorization server for self-hosted Claude Managed Agents? And are the operator's tests even required if the admin's tests passed?**

The added scope is `roles`, and the request must get `invalid_scope`. Any other outcome means the test failed.

The operator's tests are required too. Before the realm is used to accept workload authorization grants (the grants that a self-hosted Claude Managed Agents deployment signs), the tests for accepting grants must be run, including those that belong to the deployment's operator. Keycloak doesn't check `typ`, `agent_id`, or `resource`, so the realm's configuration makes up for those checks. If any test fails, fix that check and repeat every test.